**When a fully eligible feature still depends on the model**

A Claude API feature can be fully eligible for legacy zero data retention (Legacy ZDR) while the rating fails to apply to a particular model. That happens with Covered Models, which require 30-day retention unless the organization qualifies otherwise: the rating counts only where the organization qualifies for that model under Legacy ZDR. Full eligibility appears as "Yes", alongside "Yes (qualified)" and "No", in the feature eligibility tables for Legacy ZDR, Enterprise Frontier Safeguards ZDR (beta) and HIPAA readiness.